**Our service keeps its Claude key in a variable called `MY_API_KEY`. How do I make the C# client use that particular key?**

Set the `ApiKey` property when you construct `AnthropicClient` in the Anthropic C# SDK, and read the value at run time instead of writing it as a literal:

```csharp
using Anthropic;

AnthropicClient client = new() {
    ApiKey = Environment.GetEnvironmentVariable("MY_API_KEY") ?? throw new Exception("MY_API_KEY is not set")
};
```

The `?? throw` part stops the program with a clear message when the variable is missing. Reserve this form for cases like yours, where a specific key must be injected, and never hardcode the key. Otherwise, plain `new()` picks up `ANTHROPIC_API_KEY`, `ANTHROPIC_AUTH_TOKEN`, or an `ant auth login` profile.